**Q: We want the entire Managed Agents service running on our own hardware. Setting the environment type to `self_hosted` does that, right?**

It doesn't. A `self_hosted` environment gives you a self-hosted sandbox: your infrastructure executes the tools, while Anthropic keeps running the agent. The offering that places the whole service on your infrastructure is a separate one, called self-hosted Claude Managed Agents.

The distinction also affects data retention. Claude Managed Agents, which is in beta, isn't eligible for zero data retention (ZDR), with one exception: self-hosted Managed Agents under Legacy ZDR. That exception names the full self-hosted service, so hosting only the sandbox doesn't qualify. Sessions are stateful resources, and their transcripts persist until you delete them.